**Q: We teach Illustrative Mathematics. If I just tell Claude "Grade 6, Unit 2, Lesson 3," how does the differentiation skill find my lesson?**

Anthropic's `k12-lesson-differentiation` skill looks it up with the Learning Commons Knowledge Graph tool `find_curriculum_lessons`, passing `author="Illustrative Mathematics"`. Two conditions must both hold: Illustrative Mathematics (IM) is confirmed as the curriculum, and you named the lesson (Scenario B3 in the skill). If you uploaded or linked it, the step is skipped because the content is already available.

Your example names the lesson by position, so the skill uses `ordinalName="Grade N, Unit N, Lesson N"`, expanding any abbreviations first. Had you given a title, it would use `lessonName="<content words from the title>"`, with no grade, unit or lesson numbers.